**What headings go in the closing summary of an eval hill-climb? I want to match the `/claude-api hillclimb` format.**

`/claude-api hillclimb` tunes a Claude-powered app against a fixed eval, and when the loop ends it rewrites `narrative.md`, the run's written account, one last time. The file has two layers. The final status table stays on top, where it sat during the loop's rounds. Beneath it comes an executive summary in four parts:

1. **Recommended change**
2. **Versus baseline**
3. **Why trust this**
4. **What else was tried**

Case-by-case results belong in `report.html`, which is regenerated after this rewrite and is the file to open for per-case detail.